**Q: Could someone show a working `gateway.yaml` snippet for cross-account Bedrock in the Claude apps gateway?**

Here is an Amazon Bedrock upstream that assumes a role in another AWS account:

```yaml
upstreams:
  - name: bedrock-isolated
    provider: bedrock
    region: us-east-1
    auth: {}                           # the gateway's own role: it only calls STS
    assume_role:
      role_arn: arn:aws:iam::222222222222:role/claude-gateway-bedrock
      # external_id: ${BEDROCK_ROLE_EXTERNAL_ID}
```

With `auth: {}`, the gateway uses its own role, and that role does nothing here except call STS. `role_arn` names the role whose temporary credentials sign the Bedrock requests. Uncomment `external_id` when that role's trust policy requires one; the `${...}` form reads an environment variable at boot, and boot fails if it is undefined. The gateway must run Claude Code v2.1.281 or later, since an earlier version refuses to start when it finds `assume_role`.